**Connect timeout: safe to send later**

A connect timeout on a Linked billing token refresh (Claude Platform OAuth, beta) means the request couldn't reach `auth.claude.com`. The customer's refresh token wasn't sent, so you can send it again later. A read timeout is handled the opposite way. There the request went out and no answer came in time, so the refresh might still be running. Don't send that token again: stop refreshing the customer and link them again.